**`match.condition`**

`match.condition` is a string field on an Anthropic federation rule that holds a CEL expression over the claims of a JWT. It exists for logic that the structural fields (`audience`, `claims` and `subject_prefix`) can't express. The expression must evaluate to a boolean and may reference only the `claims` variable. A constant-true expression, such as `true`, is rejected with 400. The `anthropic_federation_rule` Terraform data source exposes the field as read-only.